Counter staff at a bike rental shop ask a Ruby script which bikes are available, then wait in silence with a customer standing there. The owner's son, who wrote the script, would rather have words show up as Claude produces them.

The Claude Ruby SDK's tool runner, a beta feature that runs tools and manages the conversation, streams through `each_streaming`. The runner is created as usual with `client.beta.messages.tool_runner(...)`. The outer block receives a stream for each turn, and `stream.each` walks its events. An `Anthropic::Streaming::TextEvent` holds text in `event.text`, while an `Anthropic::Streaming::InputJsonEvent` holds a JSON fragment in `event.partial_json`.

```ruby
client = Anthropic::Client.new
# CheckBikes is the shop's tool class
runner = client.beta.messages.tool_runner(
  model: Anthropic::Model::CLAUDE_OPUS_5_6,
  max_tokens: 1024,
  tools: [CheckBikes.new],
  messages: [{role: "user", content: "Any tandems free today?"}]
)

runner.each_streaming do |stream|
  stream.each do |event|
    case event
    when Anthropic::Streaming::TextEvent
      print event.text
    when Anthropic::Streaming::InputJsonEvent
      print event.partial_json
    end
  end
  puts
end
```